Every workout plan from a fitness app must land in the user's calendar, so the developer made a tool call mandatory by setting `tool_choice` to `any`. Later she added a fixed reasoning allowance so that Claude Haiku 4.5 (`claude-haiku-4-5-20251001`) could think through recovery days. Since then, each request to the Claude API fails with a 400 `invalid_request_error`:

```text
Thinking may not be enabled when tool_choice forces tool use.
```

The allowance is extended thinking, the deprecated setting configured with `budget_tokens`, and it can't be combined with forced tool use. Two `tool_choice` settings count as forcing: `any` and a named tool. Switching from `any` to naming her calendar tool would therefore produce the same error.

To keep extended thinking on, she sets `tool_choice` to `auto` or `none`, the two values that the combination accepts.